Uploading a dataset once and having Claude analyze it across multiple sessions without re-uploading was a workflow Anthropic described on May 22, 2025, in announcing beta features for use with Claude Opus 4 and Sonnet 4. Claude would process the uploaded files while executing code and could return files such as charts and graphs. Anthropic stated in the future tense that this would come from integrating two Anthropic API features: the code execution tool and the Files API.